**Zero data retention and Managed Agents**

Zero data retention, abbreviated ZDR, is not available for Claude Managed Agents (beta), with a single exception: self-hosted Managed Agents under Legacy ZDR. A session is a stateful resource, which means that it keeps stored state, and its transcript remains until you delete it. A session that finishes its work still has its transcript.